**The new Compose directory and local customizations**

The new Compose directory of a self-hosted Claude Managed Agents upgrade receives local customizations in two different ways. Files that you added yourself are copied across from the old directory, and in your own Compose files you confirm that relative paths still work. Other files that came from the old archive and that you modified (apart from `.env` and `compose.config.yaml`, which are copied) get their edits made again in the new versions. Overwriting the new versions with the old ones would throw away what the new release changed.